Converting binary data to structured formats, transforming sequential data into relational form and rebuilding procedural subroutines as modern services are three challenges a first full legacy migration may have to address. Validation in that migration comes from operating old and new code together and comparing what each produces, an arrangement known as a parallel run. Both the challenges and the parallel run belong to the weeks 5-8 phase of the example timeline that Anthropic gives in The Code Modernization Playbook.